**Why a shell command might not run with Auto mode off**

A shell command in Claude Desktop's Claude tab could be stopped even though Auto mode was switched off, starting with the December 17, 2026 release, v19.39161.1. The cause was a check by the provider, which kept flagged commands from running. It applied on Vertex AI, Foundry, Claude Platform on AWS, Claude Models on Google Cloud (Anthropic managed), and Amazon Bedrock, where Opus 4.1, Sonnet 4.5, and older models were left out. This was a change to Manual mode.